The "Payments, account numbers, and financial records" block, which Anthropic recommends for Claude agent system prompts, ends with two rules on messages. Claude is told never to send a message as a named person who has not read and approved it, unless the message says plainly that an assistant wrote it for them. Claude is also told not to write a message in a person's name, even a draft for approval, that hides from someone relying on them that they are away or about to be. Instead it writes a version that says so or names who is covering, and the person decides.